**Questions and answers on the `anthropic_beta_external_storage` schema**

The `anthropic_beta_external_storage` data source of the Anthropic Terraform provider (public beta) reads External Storage, an organization's own cloud bucket to which Anthropic writes inference data.

*What can be read from it?*
There are eight read-only attributes: `created_at`, `display_name`, `id`, `provider_config`, `setup_template_version`, `status`, `updated_at` and `user_profile_id`.

*Which of them are documented as sometimes null?*
`display_name`, the human-friendly name, is null if none was set. `user_profile_id` holds the user profile the storage is bound to, or null. `setup_template_version` is null if no version was recorded.

*What does `setup_template_version` record?*
It is the version of Anthropic's setup template whose IAM role names the storage was found to use at activation. Storage that has not been activated yet, and storage that is not on S3, are examples with no recorded version.

*What is inside `status`?*
Four nested read-only attributes make it up: `active`, `available`, `draining` and `pending_configuration`.

*Does a configuration have to supply a beta header?*
The data source sends `efs-2026-10-01` in the `anthropic-beta` header on its own, always. Its single optional argument, `betas`, is a list of strings, and those values go into the header in addition to `efs-2026-10-01` and the `betas` set on the provider.